**We're migrating our app to a different Claude model. The plan is to score old and new outputs separately and subtract. Any objections?**

When your quality criteria are fuzzy, that tends to be the less accurate route. Judges are better at answering "which of these two is better" than at placing a single output on an absolute scale.

Consider pairwise blind comparison instead. A judge reads the input along with two candidate outputs, typically one from the current system and one from a baseline, and picks the better of the two. You can optionally give it a short rubric to judge against. The method is the natural fit whenever the eval's question is inherently comparative, which covers a model migration like yours as well as v1 versus v2 of an app.